A cross-marketplace dependency in Claude Code is a plugin dependency that comes from a different marketplace than the declaring plugin's own. By default, Claude Code doesn't install it. The default prevents one marketplace from silently installing plugins from a source that the user hasn't reviewed. There is one exception: the allowlist check is skipped for a dependency that the user already has installed and enabled at the same scope. A user who installs the dependency first, at that scope, can then install the dependent plugin.